**Q: I remember the mcp-builder tsconfig compiling to CommonJS with strict mode left off. Is my memory right?**

It isn't. The tsconfig.json template in the Node/TypeScript MCP guide of Anthropic's mcp-builder skill (anthropics/skills, for projects already on v1 of `@modelcontextprotocol/sdk`) sets `module` and `moduleResolution` to Node16 and turns `strict` on. It uses ES2022 for both target and lib, and it compiles from `./src` into `./dist`, leaving out `node_modules` and `dist`. Here is the full template:

```json
{
  "compilerOptions": {
    "target": "ES2022",
    "module": "Node16",
    "moduleResolution": "Node16",
    "lib": ["ES2022"],
    "outDir": "./dist",
    "rootDir": "./src",
    "strict": true,
    "esModuleInterop": true,
    "skipLibCheck": true,
    "forceConsistentCasingInFileNames": true,
    "declaration": true,
    "declarationMap": true,
    "sourceMap": true,
    "allowSyntheticDefaultImports": true
  },
  "include": ["src/**/*"],
  "exclude": ["node_modules", "dist"]
}
```